**Q: Called `await client.query(...)` on a `ClaudeSDKClient` (Python Agent SDK). How do I print just the words Claude wrote?**

Read the reply from `client.receive_response()` and filter twice. First keep the messages that are `AssistantMessage` instances, then walk their `content` and keep the blocks that are `TextBlock` instances. Each of those has a `text` attribute with Claude's words. Inside your async function, with a connected client and the user's message in `user_input`:

```python
from claude_agent_sdk import AssistantMessage, TextBlock

await client.query(user_input)
async for message in client.receive_response():
    if isinstance(message, AssistantMessage):
        for block in message.content:
            if isinstance(block, TextBlock):
                print(block.text, end="")
print()
```